**Q: Checking before I show this to my team: the web shop example in anthropics/oncall-kit declares its bindings read-only with no exceptions, yes?**

Yes. `STACK.md` is the kit's map from on-call capabilities, such as `metrics`, `logs` and `pager`, to the connections or channels bound to them. In the fictional run1-webshop example, the file ends with an "Access posture" section, which states that bindings are read-only and lists any exceptions. In full, it reads:

```
## Access posture

All bindings are read-only except: none.
```

Exceptions are listed after "except:", and this example lists none. The statement describes a made-up web shop's `#checkout-oncall` setup, in a file generated on 2026-06-02 and labeled as a fictional example artifact.